**Q: I've always assumed the admin version of a Zoom scope includes whatever the plain one has. So `chat:read:admin` covers all of `chat:read`, right?**

Not quite. In the classic OAuth scopes reference that ships with the Zoom plugin in Anthropic's knowledge-work-plugins repository, both scopes carry the description "View Chat Message Info", but `chat:read:admin` lists one API fewer. The missing one is Get file info, which of the two appears only under `chat:read`.

The other six match. `chat:read:admin` lists List shared spaces, Get a shared space, List shared space members, List shared space channels, List custom emojis and List pinned history messages of channel, all of which `chat:read` lists as well.